A data engineer is asked to chart how his company's project labeling scheme in Claude has changed: when each label name was introduced, when it was retired, and which ones are still in use.

The Claude Admin API's List Project Tag Keys endpoint (`GET /v1/organizations/apps/project_tag_keys`) returns both dates on every `BetaProjectTagKey` object. `created_at` is the RFC 3339 datetime at which the tag key was created. `archived_at` is the RFC 3339 datetime at which it was archived, and it is `null` while the key is active. A timestamp looks like `2019-12-27T18:11:19.117Z`.

His parser must therefore accept `null` for `archived_at` and treat it as "active". Archived keys are returned only when he sets `include_archived=true`, since the parameter defaults to `false`. The Admin API for project tags is in beta for eligible Claude Enterprise organizations.